**Q: Total beginner here. I tried to think through Claude Managed Agents starting from the session, and I got confused. What comes before it, and what comes after?**

Two things come before the session and one comes after. The minimal end-to-end flow runs agent, then environment, then session, then stream, so the session is the third of four steps. The agent from step one has a lifecycle of its own, with operations to create it, update it, list its versions and archive it. Sessions change over time too: they pass through status transitions, and idle and terminated are among the statuses that you will meet.